To show which care tip backed an answer, a houseplant app runs fuzzy string matching between Claude's reply and its care sheets. The matching often lands on the wrong tip.

The Claude Messages API reports the location itself when each care sheet is sent as a `search_result` block with `"citations": {"enabled": true}` and one text block per tip in `content`. Suppose the fern sheet holds light, watering, humidity and feeding tips in that order. A citation from `claude-opus-5-6` covering watering and humidity looks like this:

```json
{
  "type": "search_result_location",
  "cited_text": "Water twice a week. Mist the fronds daily. ",
  "source": "https://example.com/care/fern",
  "title": "Fern Care",
  "search_result_index": 0,
  "start_block_index": 1,
  "end_block_index": 3
}
```

`start_block_index` and `end_block_index` name the covered blocks of the `content` array, and `cited_text` holds exactly the text of those blocks, joined together. It equals `content[start_block_index:end_block_index]`, so the app can look up tips by position and drop the matcher. Whole blocks are cited, never substrings within a block.